"Are you still there?" a recruiter types into a hiring tool while its agent screens a batch of applications. Sometimes an answer appears at once, sometimes much later, and sometimes never. The developer's code waits for exactly one reply per question and hangs.

All three outcomes are possible in a Claude Managed Agents session with async tools, a beta feature under the header `managed-agents-2026-04-01`. When a `user.message` event arrives while the agent's scripts are open, the agent can read it and respond before the scripts end, or it can read it later. The reply might not come until a script gives output. If the agent starts a script or a wait in the same response, the reply might never arrive as an `agent.message` event. The hiring tool should show the question as sent and carry on without blocking on a reply.